**`aud` and `exp` in Claude Tag gateway tokens**

The `aud` claim in a Claude Tag identity token holds the address of your gateway, the service you run between Claude and your internal systems, as the console stores it. The console converts the host to lowercase, giving a value such as `https://gateway.example.com`. Since `aud` is a JSON array with one element, check it through your JWT library's audience option. The `exp` claim marks expiry, which comes 10 minutes after the token is issued; check it while allowing up to 60 seconds of clock skew.